**Is there any setup where Claude's code execution tool doesn't bill for run time?**

There is: use it together with web search or web fetch. When your Claude API request includes `web_search_20260209` (or later) or `web_fetch_20260209` (or later), code execution tool calls carry no charge beyond standard input and output token costs. Either tool is enough, but check the version in the tool name, because the free treatment starts at those versions.

The companion tool keeps its own pricing. On the Claude API, web search costs $10 USD per 1,000 searches plus tokens, while web fetch has no charge beyond tokens. Without one of these tools in the request, code execution is billed by execution time, separately from token usage.